**Design note: retention terms as a factor in choosing a cloud route to Claude**

This note compares four cloud routes to Claude by who sets the retention terms. It uses two terms. Zero data retention (ZDR) means prompts and responses are not stored at rest after the response returns, except to comply with law or combat misuse. HIPAA readiness is Anthropic's arrangement for retaining data with safeguards that protect protected health information.

| Route | Data processor | Retention terms |
| --- | --- | --- |
| Claude Platform on AWS | Anthropic | Same policy as the first-party Claude API |
| Claude Models on Google Cloud (Anthropic managed) | Anthropic | Same policy as the first-party Claude API |
| Amazon Bedrock | Cloud provider | The platform's own policies |
| Claude Models on Google Cloud (Google managed) | Cloud provider | The platform's own policies |

**Routes where Anthropic is the processor.** Both offer ZDR on request, so it has to be asked for. For Claude Platform on AWS, the request goes to the Anthropic account representative. HIPAA readiness is available on both as well, and each platform has its own requirements to review before relying on it.

**Routes where the cloud provider is the processor.** For Amazon Bedrock and the Google managed offering, look to the provider's data retention and compliance policies for controls equivalent to ZDR and HIPAA readiness.

**Consequence for the design.** An application moving from the first-party Claude API to Claude Platform on AWS or to the Anthropic managed Google Cloud offering stays under the same retention policy. A move to either provider-processed route calls for reading that provider's policies.